A research director has four kinds of requests piling up: a profile of one company, a review of financial results, a close reading of transcripts, and a side-by-side look at several firms. He wonders whether a single Claude plugin is meant to cover all four.

The listing for S&P - Deterministic Retrieval in the Claude marketplace names those four uses. It calls the plugin ideal for company-specific research, financial analysis, transcript intelligence and multi-entity comparisons. That is the listing's own claim about the Kensho-built plugin, which gives structured, API-driven access to S&P Global data. Its tool names line up with the director's pile: `get_company_summary_from_identifiers`, `get_financial_statement_from_identifiers`, `get_transcript_from_key_dev_id` and `get_competitors_from_identifiers` are all on the list.